Product descriptions in a craft marketplace's seller tool occasionally end mid-sentence. The tool displays Claude Managed Agents text as it is generated, and the developer keeps whatever fragments were joined as the final copy.

Live previews are best effort, so they call for accumulate-and-reconcile: treat the preview as a scratch buffer keyed by `(event_id, index)`. Create an empty entry at `event_start`, append text at each `event_delta` and render it, then discard the buffer when the buffered `agent.message` with the same `id` arrives. In Python, on parsed JSON events:

```python
previews = {}

def handle(event):
    if event["type"] == "event_start":
        previews[event["event"]["id"]] = {}
    elif event["type"] == "event_delta":
        parts = previews[event["event_id"]]
        index = event["delta"]["index"]
        parts[index] = parts.get(index, "") + event["delta"]["content"]["text"]
        render(parts)
    elif event["type"] == "agent.message":
        previews.pop(event["id"], None)
        render(event["content"])
```

Here `render` is the tool's own drawing function. The description that gets saved is the message's content.